An engineer at a manufacturer finds that the company wiki, which asks each laptop for its certificate, will not load inside Claude Desktop. She added a setting to her local configuration file. The app shows it, yet nothing changed.

The key is `builtinBrowserClientCertificateHosts`, a string array for third-party (3P) deployments since version 5.11492.0. Listed sites that request a client certificate in the built-in browser or a preview pane get the first matching one from the device's store, without asking. Unset means none. Unlisted sites get no certificate from these panes, which also make no background requests to a host you declared unless an entry names it.

Only machine-wide device management can set it. A value from per-user Windows policy or the local file is shown but not applied, a bootstrap server's value is ignored, and the Admin Console does not offer it. Changes apply at the next start.